**Decision guide: remove a member, rename the group, or delete it**

Team changes in a Claude Enterprise (claude.ai) organization often call for changes to groups, the named sets of members that carry role permissions. The Admin API offers three operations for this. Each needs an Enterprise Admin API key with the `write:rbac_groups` scope, and each returns 400 for `scim` groups, which an identity provider owns.

**One person leaves the team but stays at the company.** Use `DELETE /v1/organizations/rbac_groups/{rbac_group_id}/members/{user_id}`. The person drops out of the group and keeps their organization membership. The response echoes `rbac_group_id` and `user_id` with `type` `"rbac_group_member_deleted"`.

**The team continues under a new title.** Use `POST /v1/organizations/rbac_groups/{rbac_group_id}` with the new `name`. Nothing besides the name is editable at this endpoint, so it is no route to changing roles. With the Python SDK:

```python
client.beta.organization.rbac_groups.update(
    "rbac_group_01UvWxYzAbCdEfGhIjKlMn", name="Platform Engineering"
)
```

**The team is disbanded.** Use `DELETE /v1/organizations/rbac_groups/{rbac_group_id}`, which returns the group's `id` and `type` `"rbac_group_deleted"`:

```python
client.beta.organization.rbac_groups.delete("rbac_group_01UvWxYzAbCdEfGhIjKlMn")
```

Weigh the effects before deleting. Nobody is removed from an organization, but everyone in the group loses the permissions granted by its attached roles. If the group had a spend limit, that limit no longer applies to those people. Deleting and recreating a group just to change its title would trigger both effects, so a rename is the right call for that case.